To have Microsoft Entra ID provision people into Claude automatically, an admin takes the Tenant URL and Secret Token from the WorkOS setup flow in Claude's Identity and access settings. In Entra's Claude application, these are entered after opening **Provisioning → Get Started** and choosing **Automatic** as the Provisioning Mode. **Test Connection** verifies them. The email attribute under **Mappings** must point to the same field as the SSO email claim (typically `user.mail`) before Provisioning Status is switched **On** and saved. This is SCIM provisioning, offered only on Enterprise plans and eligible Console organizations, with an Entra ID P1 or P2 license.